The difference between an assistant that merely replies in text and one that acts is the ability to read code, change files, execute commands, search the web and reach external services. In Claude Code, these abilities come from tools. They also serve as Claude's feedback channel, since whatever a tool returns flows back into the loop and informs the following step.